Tracking active sessions on the backend is necessary when working with Zoom Realtime Media Streams (RTMS), Zoom's WebSocket-based service for live meeting media, because opening a new connection kicks out the one already in place. The zoom-rtms skill in the partner-built Zoom plugin of anthropics/knowledge-work-plugins gives this advice under its warning that RTMS allows only one connection.